Three hand-written mapping functions sit in the codebase of a board game rules assistant. One reshapes tool definitions from a Model Context Protocol (MCP) server, another reshapes its prompts, and the last reshapes its resources, all so that the Claude API will take them. The maintainer is tired of owning that glue.

The Anthropic TypeScript SDK ships helpers for this translation. They convert MCP types into Claude API types, which cuts the boilerplate around MCP tools, prompts and resources. All four come from one beta module:

```typescript
import {
  mcpTools,
  mcpMessages,
  mcpResourceToContent,
  mcpResourceToFile
} from "@anthropic-ai/sdk/helpers/beta/mcp";
```

`mcpTools` handles tools and `mcpMessages` handles prompt messages. Resources have two options: `mcpResourceToContent` for message content and `mcpResourceToFile` for uploads. One exception applies when swapping out the old code: `mcpMessages()` and `mcpResourceToContent()` throw `UnsupportedMCPValueError` for a value that the Claude API doesn't support.